`stop_reason` `"refusal"` is how a Claude Messages API stream ends when a safety classifier stops the response for a possible policy violation, an outcome called a streaming refusal. The stream closes normally, with no error event, and the stop reason comes only at the end. This Python SDK example reads it from the final message:

```python
client = anthropic.Anthropic()

with client.messages.stream(
    model="claude-opus-5-6",
    max_tokens=1024,
    messages=[{"role": "user", "content": "How do I prevent buffer overflows in C?"}],
) as stream:
    for text in stream.text_stream:
        print(text, end="", flush=True)
    response = stream.get_final_message()

if response.stop_reason == "refusal":
    print("\n[This response was stopped. Try rephrasing your message.]")
```